Prompt caching applies to content that an application sends to Claude in every request, such as a system prompt or a set of documents. Caching that repeated material saves both time and money. The Claude Academy course on giving Claude the right context teaches this with the Messages API, while Claude Managed Agents, now in beta, has prompt caching built in.